A low-cost way to get data out of a plant system is to have the customer's IT run an export on a schedule and keep it running. Freshness then depends entirely on how often the export happens, so real-time data is off the table. There is also a risk that the job stops without anyone noticing. Anthropic's Claude for Manufacturing plugin calls this arrangement a scheduled export contract and places it at Tier 7 of the access ladder in its custom-connector skill.